**Got the Claude Desktop config saved as `desktop-config.json`. Exact commands to push an edited version?**

Build the write body with `jq`, edit it, and POST it to the Admin API using a key with the `write:desktop_config` scope in `ANTHROPIC_ADMIN_KEY`:

```bash
jq -e 'select(.version != null) | {config, status, group_settings, expected_version: .version}' \
  desktop-config.json > update.json
# Edit update.json, then:
curl -sS --fail-with-body -X POST https://api.anthropic.com/v1/organizations/desktop_config \
  -H "x-api-key: $ANTHROPIC_ADMIN_KEY" \
  -H "anthropic-version: 2023-06-01" \
  -H "content-type: application/json" \
  -d @update.json
```

The `jq` filter removes `version`, `checksum`, and `updated_at`, which would cause a `400`. It also copies the version you read into `expected_version`, so the write fails with `409` if the configuration changed since your read. The write replaces the whole document. `--fail-with-body` needs curl 7.76 or later.